**Review dialogue: two students before the final quiz**

Two classmates, Priya and Tom, are reviewing Claude Academy's AI Fluency for Students course after finishing Lesson 5, "Being the human in the loop."

**Tom:** I finished Lesson 5. Is anything left before I get the completion badge?

**Priya:** You need to take the final quiz. It is in the next lesson, and taking it earns the badge.

**Tom:** Then test me. Start with the framework.

**Priya:** What is it called, and what is it for?

**Tom:** It is the 4Ds, a framework for thoughtful AI interactions. The course lists four qualities for those interactions: effective, efficient, ethical and safe.

**Priya:** Correct. Who is "the human in the loop"?

**Tom:** That is the decision-maker, the one steering the interaction using judgment, creativity and ethics.

**Priya:** Does that apply only to important tasks?

**Tom:** No. The course says it means maintaining decision-making control in all AI interactions.

**Priya:** What does the course say that people contribute?

**Tom:** It names insight, judgment and care as irreplaceable. It also says that your specific talents, experiences and perspectives stay uniquely valuable.

**Priya:** Here is the last one. Once you have the badge, have you finished learning AI Fluency?

**Tom:** I will have completed the course material, but the course describes AI Fluency itself as a journey of continuous learning and ethical development.